**`ws.id` from `workspaces.create` (Claude Admin API, Python)**

`ws.id` is the identifier on the workspace object that `client.beta.organization.workspaces.create(name="Production")` returns. `workspaces.members.add` takes it as the first argument, followed by `user_id` for the person and `workspace_role` for the role in that workspace. Keeping the return value lets a script add a user straight after creating the workspace.

```python
ws = client.beta.organization.workspaces.create(name="Production")
client.beta.organization.workspaces.members.add(
    ws.id, user_id="user_...", workspace_role="workspace_developer"
)
```